`name`, `packages` and `networking`, the Claude Managed Agents (beta) environment fields as Python writes them, become `Name`, `Packages` and `Networking` in the C# and Go SDKs. The networking settings vary as follows:

| Python | Java | PHP | C# | Go |
| --- | --- | --- | --- | --- |
| `allowed_hosts` | `allowedHosts` | `allowedHosts` | `AllowedHosts` | `AllowedHosts` |
| `allow_package_managers` | `allowPackageManagers` | `allowPackageManagers` | `AllowPackageManagers` | `AllowPackageManagers` |
| `allow_mcp_servers` | `allowMcpServers` | `allowMCPServers` | `AllowMcpServers` | `AllowMCPServers` |

Only the last row has a distinct spelling in every SDK.